Picking up a cut-off reply, reminding the model of context and heading off needless refusals were all reasons to prefill the final assistant turn. Claude Sonnet 5.6 returns a 400 error for such a prefill. To continue a reply, write something like "Your previous response was interrupted and ended with `[previous_response]`. Continue from where you left off." For refusals, plain instructions usually suffice. All three replacements, reminders included, go in the same place in a Messages API request: the user turn.